Two people on a team that runs a pharmacy-inventory agent on the Claude API are comparing notes about lost reasoning. One reads API responses, the other compares saved requests offline, and they wonder whether their labels can go in one spreadsheet.

They can. Preserved thinking replays earlier `thinking` blocks, and the API's prefix check confirms that the conversation before each block is unchanged. A failure is described by a `pattern` word, and the API's diagnosis header and the `prefix_diff.py` diff script use the same words. Every pattern also comes with a `kind`, a broader category: `system_rerendered` has the kind `system_changed`, while `tool_set_changed` and `tool_schema_changed` share `tools_changed`. The team records both columns. One caution applies: summary-plus-tail compaction can produce different pattern words from one code path, so that cause is identified by its kind and the diff's attribution lines.